After her company bought a smaller firm, an IT integration lead is tracking the steps to bring the firm's Claude organization under a parent organization. Her spreadsheet has an empty cell for "was the proposal to join ever created?", and nobody answers her emails.

The Claude Compliance API can fill that cell. The activity type `org_parent_join_proposal_created` records that an organization parent join proposal was created, and `GET /v1/compliance/activities` can be filtered to it:

```
GET /v1/compliance/activities?activity_types[]=org_parent_join_proposal_created
```

Besides `type`, `actor`, `id`, `created_at`, `organization_id` and `organization_uuid`, the activity carries `incoming_organization_uuid` and `incoming_organization_id`. Both are optional, nullable strings, so she checks each before matching an activity to a row. The endpoint lists activities for the authenticated tenant, which is the caller's parent organization or, for an organization with no parent, the organization itself.